**Design note: citation granularity for a meeting assistant on the Claude API**

Our assistant answers questions over meeting transcripts, written reports and retrieved passages, using the Claude API's citations feature to attach supporting passages to claims. The main design choice is the document type for each input, because that choice controls chunking.

Chunking is the step in which document contents are divided into units, and the unit sets the smallest thing a citation can point to. With sentence chunks, Claude can cite one sentence, or it can join a run of consecutive sentences to cover a paragraph or more.

The types behave differently. Plain text is split into sentences by the API. For a PDF, the API extracts the text and then splits it into sentences. A custom content document is a list of content blocks that we supply, and the API keeps them as given without dividing them further.

Decisions:

- **Reports** go in as plain text or PDF, since automatic sentence chunking suits prose.
- **Transcripts and bulleted action lists** go in as custom content. These are cases where more control over granularity is useful, and we plan one block per speaker turn or bullet.
- **RAG chunks**, meaning passages returned by our retrieval step, depend on the goal. Where we want specific sentences cited, each chunk becomes its own plain text document. Where a chunk should stay whole, or we want to subdivide it our own way, it goes into custom content.